For a birdwatching app, Ingrid is adding a progress panel that follows an agent as it sorts thousands of sighting notes in parallel. Her Python backend treats the agent's settings and incoming events as loose dictionaries, and a misspelled key has already cost her an afternoon.

The backend uses dynamic workflows in Claude Managed Agents (beta), where the agent writes a workflow and runs it across many agents. The SDK has its own types for this, and she should use them. `BetaManagedAgentsMultiagent20261001Params` describes the `multiagent_20261001` block that turns workflows on, and the name is identical in Python and TypeScript. Every `workflow_run.*` event has a type as well.

These types come with the SDK release that adds dynamic workflows. In Python that is 1.13.0 or later, so Ingrid checks her installed version first and upgrades if it is older.